**Q: Two of our federation rules overlap, so the same JWT satisfies both. Which one wins?**

The one your client asks for. In Workload Identity Federation for the Claude API, Anthropic evaluates rules by ID. The client specifies a rule (`fdrl_...`) in the exchange request, and Anthropic verifies that the JWT meets that rule's match criteria. There is no implicit rule search, so the other rule plays no part in that exchange.

A single federation issuer, meaning a registered OIDC identity provider, can have many rules, such as one for each team, namespace, or permission level. Make sure each workload names the rule intended for it, since that rule supplies the target service account, scope, and token lifetime.